**Q: I came back from a meetup with a few business cards and some names in my notes. Can Claude get them into GoHighLevel with the Contact Manager plugin, and will it notice if someone's already in there?**

Yes to both. The Contact Manager for GoHighLevel plugin, made by MakeBox AI, has a skill called `add-contacts` for this job. It adds one new GoHighLevel contact or a small pasted list, and its description gives a business card, an email or notes as example origins for the details. The skill checks for people who already exist before it adds anyone. The description limits the scope to a single contact or a small list, which fits a handful of cards and names.